Claude Science is an app from Anthropic for research work, presented as a workbench for scientists. Anthropic announced on June 30, 2026 that it was available in beta. The new app brings together the tools researchers use most, produces auditable artifacts, and runs jobs on the user's own compute.